**I remember fallback credit covering just the newest release in each Claude family. Still accurate?**

No, the list includes more than one version per family. Fallback credit is the Claude Platform beta (header `fallback-credit-2026-07-01`) that bills a retry on another model at cache read prices, which differ by model, when the retry sends the refusal's token. Ten models are listed as supporting it:

- Fable: `claude-fable-5`, `claude-fable-5-1`, `claude-fable-5-2`
- Mythos: `claude-mythos-5-1`, `claude-mythos-5-2`
- Opus: `claude-opus-5`, `claude-opus-5-5`, `claude-opus-5-6`
- Sonnet: `claude-sonnet-5-5`, `claude-sonnet-5-6`

The version numbers do not line up across families, so check the exact ID. Fable and Opus have three entries each, while Mythos and Sonnet have two.